An indie studio uses `claude-fable-5-1` for an agent that maintains the lore files of its fantasy series. The writers want to confirm edits before they happen, and the developer, having seen only examples with `claude-opus-5-6`, asks whether this requires switching models.

It doesn't. Permission policies in Claude Managed Agents (beta), which control when tool calls run, support these Fable models: `claude-fable-5-2`, `claude-fable-5-1`, and `claude-fable-5`. The supported Mythos models are `claude-mythos-5-2`, `claude-mythos-5-1`, `claude-mythos-5`, and `claude-mythos-preview`.

The studio keeps its model and sets `always_ask`, under which each call waits for approval. In Python:

```python
agent = client.beta.agents.create(
    name="Lore Keeper",
    model="claude-fable-5-1",
    tools=[{
        "type": "agent_toolset_20260401",
        "default_config": {"permission_policy": {"type": "always_ask"}},
    }],
)
```